Half the tooling at a drone-survey company runs on Kubernetes, and the rest sits on a plain Linux VM beside the flight-log MCP server. An engineer must decide where to run the piece that connects that server to claude.ai.

The piece is the tunnel stack of a Claude Enterprise MCP tunnel, and each environment has its own route. On Kubernetes, the tunnel is set up with Helm. On a Linux host or VM, it is deployed with Docker Compose.

The engineer picks the VM and checks it against four requirements:

- Docker Compose 2.24 or later
- A user account with access to Docker and `sudo`
- cosign 3 or later
- OpenSSL 3

The commands run in bash or zsh. The engineer handles the deployment on the host, while an Owner or Primary Owner does the steps in claude.ai.